The notify-templates skill is a file in the anthropics/cwc-workshops GitHub repository, at `agent-decomposition/.claude/skills/notify-templates/SKILL.md`. It belongs to StockPilot, the Code with Claude 2026 Workshop W5 titled "Compose multi-agent systems with Skills and MCP". The skill supplies fixed-format templates for Slack alerts, supplier emails and escalations, and its front matter names the task words that should cause it to load:

```
---
name: notify-templates
description: Fixed-format templates for Slack alerts, supplier emails, and escalations. Load this whenever the task is "notify", "alert", "email", or "tell ops".
---
```